An IT helpdesk bot at a university closes tickets automatically once a fix is confirmed. An admin switches on single sign-on for the school's Claude Enterprise organization, the bot checks thirty seconds later, sees the old value, and reopens the ticket with a note that the fix failed.

The bot reads the Compliance API Security posture endpoint, `GET /v1/compliance/organizations/{organization_id}/security_posture`, which returns the status of most of an organization's security controls. That endpoint evaluates controls at request time, yet a change made in the last few minutes might not show in its response. A recent `evaluated_at` timestamp therefore does not prove that a just-made change is included.

To avoid false reopenings, the bot should treat an unchanged `sso_enabled` entry right after an edit as inconclusive, let several minutes go by, and send the request again before deciding.